A `redeemed` status in `usage.fallback_credit` changes how a retry's tokens are counted. Fallback credit (beta, Claude Messages API) discounts the retry of a refused request on another model, and once it is redeemed the credited tokens leave `cache_creation_input_tokens` and appear in `cache_read_input_tokens`. This retry response has 100,000 credited tokens:

```json
{
  "usage": {
    "input_tokens": 32,
    "cache_creation_input_tokens": 0,
    "cache_read_input_tokens": 100000,
    "output_tokens": 264,
    "fallback_credit": { "status": { "type": "redeemed" } }
  }
}
```